Whether rotating the environment secret requires a restart of the Claude Code self-hosted orchestrator depends on the version and on how the secret is supplied. Restart it if it runs a version before v2.1.347, gets the secret from a variable, or reads it through a Kubernetes `subPath` mount. Otherwise, updating the file named by `--environment-secret-file` is enough: the autoscaling process adopts the new secret while running and confirms it by logging `holds a new environment secret`. The orchestrator belongs to self-hosted environments, which Team and Enterprise plans offer in public beta.